A wedding-planning app stores venue brochures with Anthropic so that Claude can compare them for couples. The developer assumed that a brochure would vanish once the chat about it ended, so he wrote no cleanup code. A listing still shows brochures from last season.

That is how the Claude Files API (`/v1/files`) behaves. It follows a create-once, use-many-times design, and files aren't scoped to a conversation or session. A stored file stays until one of two things happens: someone explicitly deletes it, or it reaches the expiration configured for it. The Files API is not eligible for zero data retention.

To clear old brochures, he lists files with `GET /v1/files`, picks out the `file_id` values of venues that are no longer offered, and deletes those files. Listing and deleting are both free, and file-related calls are limited to approximately 500 requests per minute.